**Questions and Answers: Work That Used to Go Undone**

Several findings and predictions in Anthropic's 2026 Agentic Coding Trends Report concern work that becomes feasible with AI agents.

**How much AI-assisted work is additional?**
Anthropic's internal research put the share at about 27%. These were tasks that wouldn't have been done otherwise, including scaling projects, nice-to-have tools like interactive dashboards, and exploratory work that wouldn't be cost-effective to do manually.

**What is a "papercut"?**
It is a minor issue whose fix improves quality of life but which typically gets deprioritized. Engineers reported fixing more of them because AI made that feasible.

**Does the idea extend to whole projects?**
The report predicts that it will. With timeline compression, development that once took weeks takes days, so previously unviable projects become feasible and organizations can respond to market opportunities more quickly.

**What about problems outside engineering?**
Anthropic predicts that coding capabilities will spread to non-technical teams in sales, marketing, legal and operations. Those teams would be able to automate workflows and build tools with little or no engineering intervention or coding expertise.

**Who would start those solutions?**
The report expects domain experts, who understand their problems deeply, to gain confidence in using agents to initiate solutions themselves. That removes the step of filing a ticket and then waiting for development teams. Across whole organizations, it predicts that problems not worth engineering time get solved, experimental workflows become trivial to attempt, and manual processes get automated.